A bike shop owner named Dagny wants Claude to check three suppliers' price pages each Monday. Her instructions name the suppliers but give no links, and she keeps the job in Manual approval mode. She is unsure whether it will reach the exact pages she has in mind.

Claude's scheduled tasks, offered on paid plans, limit web fetching in Manual. A scheduled run in that mode can fetch a page only when its address appears in the task's instructions, or when the address comes from a search or an earlier fetch. Supplier names alone leave the run dependent on what a search turns up. Dagny should open the task at claude.ai/scheduled-task and paste the three full addresses into its instructions. In the legacy interface, where the message box shows **Chat** and **Cowork**, Manual is labeled **Manually approve**.